**How the Claude API represents Anthropic's messages about review cases**

Anthropic can send an organization a warning, ask it a question, or request a response by a given date. Such a message may concern the organization's review cases, or it may address the whole organization instead of particular cases. The beta Compliance endpoints of the Claude API call this kind of message a review notice, and the object type that carries it is `BetaComplianceReviewNotice`.